A security architect at a defense contractor must assume sophisticated attackers, and she asks whether her agents could be protected even from the machine they run on. Anthropic's Zero Trust guide for AI agents answers this in its Advanced tier for resource boundaries: hardware isolation with confidential computing. Agents are deployed in hardware-isolated environments using technologies like AMD SEV or Intel TDX. The guide also calls for microVM architectures built on lightweight hypervisors, and for verifying the integrity of the execution environment through attestation. According to the guide, hardware isolation goes further than sandboxing because it ensures that not even the host operating system can inspect or tamper with agent workloads. Advanced is aspirational for most organizations but the baseline for high-risk deployments or stringent regulatory requirements.